**Will a long prompt still fit when Claude is reached through Google Cloud?**

A developer has built a tool that summarizes long board game rulebooks. It works on the Claude API, where each rulebook goes into a single request. The company now wants to pay for Claude through its Google Cloud account, and the developer wonders whether the rulebooks will have to be cut into smaller pieces.

They won't need resizing for this move. Claude Models on Google Cloud (Anthropic managed) is the Claude API, run by Anthropic and reached through a Google Cloud project. Its context window sizes are the same as on the Claude API. The context window is the amount of content, measured in tokens, that a model can work with in a request. Each model has its own limit, so the developer keeps using the figure for the chosen model, which is identical on both.